Claude Fable 5.2 at `high` effort, run before release, showed no measurable advantage over Claude Sonnet 5.5 at `high` on DeepResearch Bench II, a benchmark of research tasks. Anthropic found a difference of 0.5 points with a 95% interval of -1.2 to 2.2, across the 44 tasks that every setting answered and the judge fully graded. Fable 5.2 nonetheless cost $4.86 USD per task, 4.3 times the $1.13 USD of Sonnet 5.5.